An architecture firm's building code Q&A tool is upgrading its Opus and Sonnet models. The developer needs to know at which version Claude's earlier reasoning starts staying in the conversation, because long sessions with thinking enabled will fill up differently.

The cutoff differs between the two families. The Claude API keeps thinking blocks from previous assistant turns by default on Claude Opus 4.5 and later Opus models, and on Claude Sonnet 4.6 and later Sonnet models. On earlier Opus and Sonnet models, the API automatically strips those blocks from the history when the app passes them back.

After an upgrade across either line, the kept blocks count toward the context window (the text Claude can reference while responding) like any other input tokens, and they are billed as input tokens. If the firm prefers the old behavior, thinking block clearing overrides the default.